A monitoring script for Claude Managed Agents (beta) might ask two things: which sessions are there, and what are the status and usage of one in particular? The first answer comes from `client.beta.sessions.list()`, which the TypeScript SDK lets you call with empty parentheses. The second comes from passing a session ID to `client.beta.sessions.retrieve` and reading `status` and `usage` on the result.

```typescript
const sessions = await client.beta.sessions.list();

const session = await client.beta.sessions.retrieve("sesn_011CZxAbc123Def456");
console.log(session.status);
console.log(session.usage);
```